A QA engineer at a meal-delivery service finds a test in which an order agent and a credits agent both run. The test passes when the reply sounds apologetic. He asks whether that counts as testing the pair.

Under the skill in Anthropic's single-agent-loop-kit, it does not. For every chain of two or more agents, Claude opens its tasks and checks that they grade two things. One is the end of the chain: the change in the systems, such as the action log or the record written, or for a read-only chain the fact the customer needed. The other is each fact that had to survive a handoff, such as an id, date or amount, named from a production trace of that chain. A task that checks only wording, or only the first agent's part, does not cover the chain. Neither does a task failing today, until what it fails on is written down.